**The `required` list in Claude Agent SDK structured output schemas**

The `required` array of a JSON Schema names the fields that must appear in the agent's output. In the Claude Agent SDK, match it to the task: when the task might not contain all the information the schema asks for, make those fields optional by leaving them out of `required`. Doing so helps avoid structured output errors. This TypeScript contact schema defines `name` and `email` but requires only `name`:

```typescript
const contactSchema = {
  type: "object",
  properties: {
    name: { type: "string" },
    email: { type: "string" }
  },
  required: ["name"]
};
```